**Renaming a menu changes what its entry may say**

Scheduling software for community radio stations has a toolbar menu titled "Agents" with three entries: "Playlist filler", "Ad rotator", and "Claude". A redesign proposes retitling the menu "Helpers" and leaving the entries untouched.

The third entry launches Claude Managed Agents, which is in beta, and the partner branding guidelines attach a condition to the one-word label. "Claude" is allowed when it sits within a menu already labeled "Agents". Under the current title the entry qualifies. Under "Helpers" the condition is no longer met.

The developer has two simple paths. One is to keep the menu title "Agents" and leave "Claude" as it is. The other is to adopt "Helpers" and change the entry to "Claude Agent", an allowed label and the preferred one for dropdown menus. "Claude Code" and "Claude Cowork" are not allowed under either title.